**Diagnosing `Ask your admin to check Claude’s installation on <host>`**

The Claude Desktop card `Ask your admin to check Claude’s installation on <host>` appears in SSH remote sessions on devices with `sshHostProgramsPreinstalled` on. Its text reads `Claude is installed on this host but didn’t pass its startup check.` To diagnose it, open `ssh.log` in the device's logs directory and find the path and the reason recorded there. Next, run the commands listed under **Check the result** in the steps for installing the programs on the host, and run them as the SSH user.